**Matching a hook to a specific slash command**

To react to a particular Claude Code command by name or arguments, checking whether the prompt begins with something like `/deploy staging` is unreliable. A `UserPromptSubmit` hook does receive the command line as typed rather than the skill's expanded content, but in the VS Code extension the open file's path or selected text can come first in the `prompt` field. The event built for this purpose is `UserPromptExpansion`, which runs when a user-typed command expands into a prompt.